A self-hosted Claude Managed Agents server on the `anthropic` (Claude API) or `bedrock` (Amazon Bedrock) inference provider normally discovers newer models in the provider's model list. Discovery can fail if that list is unreadable to the server, or if Amazon Bedrock uses a different ID for the model. When the server hasn't found the model, an attempt to save an agent that uses it fails with `model is not supported`.